**A commit that would deploy itself**

At an online bookstore, merged configuration changes reach the cluster without anyone pressing a button. The network team is moving all outbound traffic behind a gateway, and the live link between the stock-lookup server and Claude Enterprise has to follow. The engineer wants a chance to check the outcome before automation takes over again.

The bookstore's MCP tunnel stack is installed with Helm and managed by Argo CD. For a running stack in that arrangement, turn off Argo CD's automated sync before adding the forward proxy, and leave it off until the result is verified.

The change itself is the `HTTPS_PROXY` variable, with an `http://` address, under `setup.extraEnv` and `tunnel.client.extraEnv` in `values.yaml`. If the stack uses the chart's egress policy, leave `anthropic` unchanged for now and add the forward proxy under `mcpServers` with its `cidr` and `port`.